**Q: I always resend the whole metadata map when updating a Bedrock memory store, minus the keys I want gone. But those keys are still there. Isn't it an overwrite?**

It isn't. For Claude Managed Agents on Amazon Bedrock, the `metadata` parameter of the beta endpoint `POST /anthropic/v1/memory_stores/{memory_store_id}` describes changes to apply, so omitted keys retain whatever value they had. That's why your dropped keys survive.

To delete a key, set it explicitly to `null`. To add a key or replace its value, give it a string:

```json
{
  "metadata": {
    "team": "support",
    "old_label": null
  }
}
```

Here `team` is added or replaced, `old_label` is removed, and every other key stays untouched. The parameter itself is optional and can be a map or null.